**Computer use and the Cowork option**

Computer use doesn't work in tasks started with the **Cowork** option. This limit applies to Claude Team and Enterprise organizations whose members still see **Chat** and **Cowork** as separate options. Owners who want to know what the feature needs can find the requirements in the support article Set up computer use for Team and Enterprise plans.